**One configuration for the toolset, overrides for single tools**

A Managed Agents agent on Amazon Bedrock, managed with the Anthropic Terraform provider, can have its agent toolset configured at two levels. Configuration that should reach every tool in the set goes in `default_config`. Configuration for an individual tool goes in `configs`, a list whose entries are overrides for single tools. These are the two optional attributes of `tools.agent_toolset_20260401` on the `anthropic_beta_bedrock_agent` resource. This fragment uses only the override list, for the `bash` tool:

```terraform
tools = [{
  agent_toolset_20260401 = {
    configs = [{ bash = { enabled = false } }]
  }
}]
```